**Q: How does the Claude Security plugin decide whether a setting like a debug flag matters for security?**

A: Its configuration interaction audit, stage 3 of the attack-surface-analysis skill for Claude Code, classifies options by read site and never by name. An option is security-relevant if its internal variable can influence an enforcement point, the code location where a security check executes. There are three ways to do that: appearing in a guard on the enforcement path, gating initialization that the enforcement depends on, or feeding data that the enforcement consumes.

The audit notes that options named debug, compat, legacy, performance or test frequently classify as security-relevant under this test. It records the rationale for each option, along with the exclusions.